`client.beta.messages.create(...)` is the Python SDK call for sending a turn-scoped system message, a beta Messages API feature that reaches the model for one turn. The call passes the beta header through `betas` and appends the system message, with `clear_at` set to `"next_user_message"`, after the user turn.

```python
client = anthropic.Anthropic()

response = client.beta.messages.create(
    model="claude-opus-5-6",
    max_tokens=4096,
    messages=[
        {
            "role": "user",
            "content": "Draft a short status update on the database migration for the team channel.",
        },
        {
            "role": "system",
            "clear_at": "next_user_message",
            "content": "The reader is on call: keep this reply under 50 words.",
        },
    ],
    betas=["mid-conversation-system-clear-at-2026-08-21"],
)
```